**`Its git URL can't be used` and `Its URL can't be read as an https:// or http:// address`**

These two sentences can follow `is added but ignored` in Claude Code's report about a marketplace, a catalog of plugins. The first appears in full as `Its git URL can't be used: <reason>`. Both carry the same meaning: the source URL recorded in the marketplace's entry is one that Claude Code refuses to clone or fetch from. While the entry fails this check, the marketplace and the plugins installed from it don't load.